**Briefing for MSP and IT Managers: LogMeIn Resolve in Claude**

*Subject.* LogMeIn Resolve is built for managed service providers (MSPs) and internal IT teams. It combines remote monitoring and management (RMM) with unified endpoint management (UEM). A connector in the Claude marketplace makes a Resolve environment available inside Claude, and a LogMeIn Resolve account is a prerequisite.

*Visibility across tenants.* For a provider that handles several accounts, the listing's relevant claim is a single view. It says teams can see device health, alerts and inventory across every account and tenant they manage at once, instead of opening each in turn. Questions about hardware and software inventory, such as what is deployed, where, and at which version, can be answered on the spot.

*Fleet automation.* The listing describes automating busywork by running scripts and Remote Execution jobs across the fleet. A technician can then check the status of that work without opening a separate console.

*Where the listing places the value.* According to the listing, the connector is most valuable where endpoint data meets everything around it. It gives two examples. One is correlating an alert with the ticket that the alert produced. The other is turning device and ticket history into a report that a client can read, which applies directly to providers who report to the clients they serve.

*Further information.* The listing points to logmein.com/products/resolve for more about the Resolve product.